After an admin turns down a Claude Enterprise member's request for a higher spend limit, that member may submit a fresh request immediately. The one thing that prevents a new request is an earlier one still awaiting admin action, and a member never has more than one of those at once. The Spend Limits API marks the waiting state `pending`. Its two final states are `approved` and `denied`, and a request does not move on from either. These three values make up the `status` field of a spend limit increase request.